**Q: `main.tf` is written. Exact commands to get the EFS buckets created?**

Four commands, in this order, create the Cloud Storage buckets for Enterprise Frontier Safeguards (EFS, in beta) on Claude models on Google Cloud (Google managed):

```bash
gcloud auth application-default login
terraform init
terraform plan -out=efs.plan
terraform apply efs.plan
```

The first line is a different command from the `gcloud auth login` that signs in the gcloud CLI, so run it even if you did that earlier. The plan step writes `efs.plan`, and the apply step uses that file. Terraform must be version 1.9 or later. Check the bucket names and locations in `main.tf` before applying, since neither can be changed afterward.